**Briefing: the Anthropic–BCI webinar on Claude's Financial Analysis Solution**

Anthropic and British Columbia Investment Management Corporation (BCI) presented a webinar, offered on demand, under the title "Transforming Financial Analysis at scale: How BCI leverages Claude's Financial Analysis solution." Anthropic billed it as a deep dive into how AI tools like Claude's Financial Analysis Solution are changing two areas of work: investment research and financial modeling.

BCI's part in the session came from its position as a user of the product. Anthropic describes BCI as one of Canada's leading institutional investors, and the webinar drew its real-world use cases from the firm. Under the heading "Real business impact," the program listed examples of how BCI implemented AI and how it uses AI in its investment processes.

The product side of the session centered on remote terminal capabilities. Live demonstrations showed the generation of comprehensive Excel models, presentations and expanded analytical outputs.

Three speakers were featured. Nicholas Lin is listed as Head of Product for Financial Services at Anthropic, and Ally Mueller as GTM at Anthropic. Ben Letalik represented BCI as Senior Director, Digital Transformation & Innovation. Anthropic characterized the session as combining product innovation with implementation strategies from the field that it calls proven.